**Continuing a thread after a fallback answer**

An application that continues a message thread on the Claude API gets no shortcut to the fallback model, even when that model answered an earlier turn after a refusal. The exclusion runs both ways: a fallback on such a request doesn't set up direct routing for later ones, and the request doesn't follow routing that exists. The server-side fallback (beta) mechanism that thread continuations stay out of is sticky routing.